A `tool_use` block that carries `toolset_name: 'browser'` and a `name` such as `screenshot` or `left_click` is a request for a browser action. These members are not listed one by one in a request's `tools[]` array. A single entry declares all of them together, and an entry of that kind is called a toolset. In the Anthropic TypeScript SDK, where it works through the beta Messages API methods, this browser toolset is identified as `browser_toolset_20260801`, and `navigate` is another of its member tools.